The verification access setup appears in Anthropic's Verification Portal after you enter a cloud account's ID. Run it in the account you entered, and run it exactly as displayed. Verification looks for precisely that setup, so don't alter it, whether the account is on AWS, Google Cloud, or Microsoft Azure.